Positional arguments in a Claude Code slash command are written in the body as `$1`, `$2` and so on, in the order that the user types them. The `argument-hint` frontmatter field names each one in square brackets. The `/deploy` example from the plugin-dev plugin's command-development skill takes two of them and is invoked as `/deploy staging v1.2.3`, so `$1` is `staging` and `$2` is `v1.2.3`.

```markdown
---
description: Deploy to specified environment
argument-hint: [environment] [version]
allowed-tools: Bash(kubectl:*), Read
---

Deploy to $1 environment using version $2
```